**Migration review: does a bare model-string change alter reasoning behavior?**

*A teammate's pull request only swaps our older Claude model for a Claude 5 one. He says thinking is opt-in, so nothing else changes. Approve?*

Not on that reasoning. Whether Claude thinks before answering without being asked depends on the model. Some models leave thinking off until the request includes the `thinking` parameter, which is probably where his assumption comes from. Claude 5 and later models think by default.

The Claude API bills thinking as output. If your current model is one where thinking is off by default, the same code starts paying for thinking once it points at a Claude 5 or later model. Ask him to record `usage.output_tokens_details.thinking_tokens` on both models, and lower effort if costs rise.